**Comparison: Three Skills in Automations.app's Google Docs Plugin**

Google Docs Skills - Automations.app appears in the Claude marketplace under the Verified developer tier, a label given to plugins whose developers have had their identity verified by Anthropic. The table compares three of the plugin's skills, using the descriptions in its marketplace listing.

| Skill | Works on | Task | Named features |
|---|---|---|---|
| `google-docs-client-report` | Supplied metrics and evidence | Builds Google Docs performance reports | Concise reports |
| `google-docs-research-synthesis` | Sources | Synthesizes them into a Google Docs research memo | Evidence links, clear uncertainty |
| `google-docs-api-read-planning` | Authorized Google Docs API reads | Plans or debugs the reads | Tab traversal, suggestions view, export boundaries |

Evidence figures in both of the first two skills, though at different points. For `google-docs-client-report`, it is an input: metrics and evidence are supplied, and the skill builds a concise performance report from them. For `google-docs-research-synthesis`, it shows up in the output, because the research memo that results from synthesizing the sources contains links to evidence and makes its uncertainty clear.

The third skill does a different kind of work. Where the other two produce a report or a memo, `google-docs-api-read-planning` helps with planning or debugging reads made through the Google Docs API, on the condition that those reads are authorized. Traversing tabs, the suggestions view and the boundaries of export all fall within its described scope.